An IP paralegal has been asked to sit with her supervising attorney during setup of the ip-legal plugin (repository anthropics/claude-for-legal) and wants to pull the right records beforehand. She needs to know exactly which places the questions will name.

In the plugin's cold-start interview, the jurisdiction questions come with prompts in three groups. For marks, they ask about registration in the US (USPTO), the EU (EUIPO), the UK (UKIPO), which Madrid member states, national filings elsewhere, or common-law only. For patents, they ask about grants in the US, the EPO, PCT national phase countries, and any specific jurisdictions that matter, with Germany, Japan and China as examples. For enforcement, they ask whether the team acts at US federal or state level, outside the US, and whether it enforces through watch services or only reactively "when something crosses your desk."